# The Investment Banking / M&A Tear Sheet in S&P Global's Plugin

S&P Global's partner-built plugin, kept in the GitHub repository anthropics/financial-services, contains a tear-sheet skill that produces short company profiles. One of its reference files defines the Investment Banking / M&A version: a profile written for a transaction, where the company is a potential target, an acquirer or an entry in a pitchbook. The emphasis falls on strategic positioning, segment detail, business relationships and M&A activity. Valuation appears as transaction multiples, not as an investment thesis. The default length is 1-2 pages, because banking profiles routinely run onto a second page when segment and M&A data is rich.

Six queries supply the material: profile and identification; segments and financials; valuation and comparable companies; the company's own deals over the last 5 years; comparable transactions, where data permits; and relationships and ownership. Claude is told to begin with these, then break them apart and follow up when results come back incomplete.

The first query feeds the two opening parts of the document. The header is a key-value block holding company name, ticker and exchange, HQ location, year founded, approximate headcount, market cap, enterprise value (which, like market cap, comes from the third query) and ownership. Ownership is Public, PE-backed (private equity, with the sponsor named), Family or Other. A private company is marked "Private Company" prominently, has no ticker or exchange, and shows its latest known valuation instead of market cap.

The Business Overview follows as 4-6 sentences of pitchbook prose, confident and specific, and never the description pasted from the data tools. It characterizes the revenue model, names the customer base at scale, identifies competitive moats by name and frames the growth vectors that matter to a buyer or seller.